# Code Review: A Shell Script That Looks Up a Project Tag Key

A pull request adds a shell step that calls the Claude API's Get Project Tag Key endpoint, `GET /v1/organizations/apps/project_tag_keys/{project_tag_key_id}`, to read a single tag key that the organization defined in claude.ai. The endpoint is part of the Admin API for project tags, in beta for eligible Claude Enterprise organizations.

**Submitted code**

```bash
curl https://api.anthropic.com/v1/organizations/apps/project_tag_keys/$PROJECT_TAG_KEY_ID \
    -H 'anthropic-version: 2026-10-21' \
    -H "Authorization: Bearer $ANTHROPIC_API_KEY"
```

**Comment 1, blocking: add the beta header.** The script omits `anthropic-beta: ce-project-tags-2026-10-09`, and without it the endpoint returns `404`. An SDK or the `ant` CLI would have sent the header, but curl sends only what the script specifies.

**Comment 2: the two Anthropic headers differ.** `anthropic-version` is an optional string, so the line that sets it can stay as written. `anthropic-beta`, an array of `AnthropicBeta` values, is the header this endpoint requires on every call.

**Comment 3: state which key the variable holds.** The name `ANTHROPIC_API_KEY` doesn't say what kind of key is expected. The Bearer token here has to be an organization-level Admin API key with the `read:project_tags` scope, so note that beside the variable.

**Comment 4: a 404 can remain after the fix.** If the organization doesn't have access to project tags, the corrected request still gets `404`. The script's failure message should mention that cause.

**Revised code**

```bash
curl https://api.anthropic.com/v1/organizations/apps/project_tag_keys/$PROJECT_TAG_KEY_ID \
    -H 'anthropic-version: 2026-10-21' \
    -H 'anthropic-beta: ce-project-tags-2026-10-09' \
    -H "Authorization: Bearer $ANTHROPIC_API_KEY"
```